Launch history for the cold-start interview, ticket context for launch-review and calendar monitoring by the launch-watcher agent all become available in Anthropic's claude-for-legal Product Counsel Plugin once a tracker is connected. The plugin ships with connectors for Linear, Atlassian (covering Jira issues and Confluence pages) and Asana, as well as Slack and Google Drive. All five are configured in the file `.mcp.json`.